**Q: Our config file has `effort: adaptive`, copied from an internal wiki. Is that a real level, somewhere between medium and high?**

It isn't a level at all, so take it out. `adaptive` is the name of a thinking mode, the one in which Claude determines when and how much to think. It belongs to the thinking control and should never be passed as an `effort` value in the Claude API.

Effort values have names such as `low`, `medium`, `high`, `xhigh` and `max`; Claude Sonnet 5.5, for example, supports all five. A valid Messages API argument in the Python SDK looks like this:

```python
output_config={"effort": "medium"}
```

The two settings work together: in adaptive mode, the effort level steers how often and how deeply Claude thinks.